**Wiring up the Deny button**

*Connector sign-up with Claude. Permission screen has Allow and Deny. What should Deny send?*

A redirect with `error=access_denied`. The permission screen is the page where a person allows an OAuth client, such as Claude, to access their account with you. When they decline there, send the browser to the `redirect_uri` from Claude's authorization request, and include the `state` from that same request.

The usual time limit applies: if you saved Claude's request more than 30 minutes earlier, skip the redirect, since Claude refuses it, and ask the person to connect again from Claude. Signing in with Claude is in beta, and its behavior can change.